**Q: I created a Claude API telemetry destination without touching any trace options. What do I get by default? I expected full prompts in the spans.**

The default is metadata only. In a telemetry destination's `traces` settings, `content_mode` controls what the exported spans contain, and it defaults to `metadata_only` when you create the destination with the beta endpoint `POST /v1/organizations/telemetry_destinations`. Content, meaning model prompts and responses and tool inputs and outputs, belongs to the `content` mode. On update, setting `content_mode` to `null` puts it back to `metadata_only`.

The separate `traces.enabled` boolean controls whether the destination receives traces at all. It defaults to true on create and cannot be null, so send `false` to turn traces off:

```json
{"traces": {"enabled": false}}
```